**Q: I uploaded a third-party skill on Claude Enterprise and can't run it yet. What's holding it up?**

Skill scanning may be the cause. On the Enterprise plan, if your organization has skill scanning turned on, each third-party skill you upload or edit is checked for malicious content before it can run. Most scans finish in about one to two minutes, so a short wait is normal. Since edits are scanned too, expect the check again after you change the skill.

A blocked skill needs action from you. You can't use it until you fix what was flagged and upload it again.